The `prefix_diff.py` script, used when migrating to preserved thinking, handles Claude API on-demand compaction (beta `compact-2026-09-04`) by finding a kept `thinking` block that appears in both the earlier request and the later one, aligning on it, and comparing from that alignment. Its coverage depends on how the `compaction` block is placed. Kept turns are checked only when the block is an `assistant` message of its own. When the block is the first content block of the first kept message, a form the API also accepts, the script does not check them.